Otto Travel is a plugin for Claude that books and manages business travel, and it also reports on trips when asked. Its Claude marketplace listing calls this feature "Trip details on demand" and names three kinds of detail: flight times, hotel addresses and confirmation numbers. The feature appears alongside the plugin's booking, change, loyalty and preference features.